# Worked example: matching a traceparent header to its span

This example uses the anthropic Python SDK's OpenTelemetry tracing (beta) to send one Messages API request, print the `traceparent` header, and look at the span it refers to. An in-memory exporter keeps finished spans in a buffer for inspection, and it may share a provider with an OTLP exporter.

```python
import anthropic
from opentelemetry import trace
from opentelemetry.sdk.resources import Resource
from opentelemetry.sdk.trace import TracerProvider
from opentelemetry.sdk.trace.export import SimpleSpanProcessor
from opentelemetry.sdk.trace.export.in_memory_span_exporter import InMemorySpanExporter

provider = TracerProvider(resource=Resource.create({"service.name": "otel-cookbook"}))
memory_exporter = InMemorySpanExporter()
provider.add_span_processor(SimpleSpanProcessor(memory_exporter))
trace.set_tracer_provider(provider)
client = anthropic.Anthropic()

raw = client.messages.with_raw_response.create(
    model="claude-sonnet-5-5",
    max_tokens=100,
    messages=[{"role": "user", "content": "In one word, what is the capital of France?"}],
)
message = raw.parse()
print(raw.http_response.request.headers["traceparent"])

for span in memory_exporter.get_finished_spans():
    print(span.name, f"{span.context.trace_id:032x}")
memory_exporter.clear()
```

The raw wrapper serves only to expose the header. `raw.parse()` recovers the message, and an ordinary `client.messages.create()` would emit the same span. The final line empties the buffer so the next inspection starts fresh.

One run sent this header:

```
00-1d5dcf464f37ba0cf3357bef68d5319e-a33e2f3d458804bc-03
```

It follows the pattern `00-<trace id>-<span id>-<flags>`:

| Part | Value | Meaning |
|---|---|---|
| Trace ID | `1d5dcf464f37ba0cf3357bef68d5319e` | The trace (tree of spans) that the SDK span belongs to |
| Span ID | `a33e2f3d458804bc` | The ID of the `anthropic.messages.create` span |
| Flags | `03` | Bit 0 (sampled) and bit 1 (random trace ID) are both set |

The trace ID of the span in that run was the same value as in the header. The Claude API reads these IDs and makes its `SERVER` span a child of the SDK's span. That server-side span never passes through your process, so the in-memory buffer does not contain it.